The commerce-architecture skill of the commerce-builder Claude Code plugin says not to let the model author a price, a figure, or a term in a shopping or merchant agent. In the anthropics/commerce-agents design, components are joined from server records instead. The skill names commerce-ui-tools as the skill that covers this rule.